**The second step of my weather agent seems disconnected from the first. I remove the thinking blocks before posting the tool result, and the Claude API accepts it. Related?**

It could be. When thinking is combined with tool use, the request that carries your tool result continues the response Claude already started. Return the assistant message exactly as you received it and Claude continues from the reasoning that led to the call. Remove all of the thinking blocks and that reasoning is lost to Claude, even in cases where the API reports no error. A successful status therefore doesn't show that the history is intact. Send the assistant message whole, keeping each `thinking` and `redacted_thinking` block in its original position, and then add the user message that holds the `tool_result`.